**Could an existing MCP group keep its charter anywhere it liked, or was there a required path?**

The path was specified. SEP-2149, the Model Context Protocol (MCP) group governance and charter template proposal created 2025-01-15, required existing Working Groups and Interest Groups to create their charters at this location, with `<name>` as the per-group part:

```
docs/community/<name>/charter.mdx
```

Each charter had to conform to the template in Part 2 of the SEP and be created within 8 weeks of the SEP's acceptance. Leads or Facilitators drafted it, and Core Maintainers reviewed and approved it. A group that produced no charter in those 8 weeks would be considered inactive and subject to retirement. SEP-2149 is Final and preserves this requirement as a historical record.